Two required fields left empty in the same Claude API request can end up in opposite places when the request is built with the Anthropic Go SDK. An unset `MaxTokens` goes out as `0`, while an unset `Model` disappears from the body. Struct tags explain the split. Maps, slices, string enums and structs other than `time.Time` are skipped at zero because they carry `omitzero`. Required primitives and required `time.Time` values are always transmitted because they are tagged `api:"required"` and lack `omitzero`.